Novus is Pendo's product for detecting and fixing usability issues in customer applications. According to Zain Lakhani, Pendo's Chief AI Officer, it began as a two-person effort: Lakhani and Pendo's CEO built it together. In a customer Q&A with Anthropic, he said, "Just the two of us were able to ship production software with the Agent SDK." Pendo, the company behind Novus, provides product analytics and AI tools that help companies understand user behavior.